An AWS-based project has three routes to Claude with stable status for this workflow: Amazon Bedrock, Amazon Bedrock through bedrock-runtime, and Claude Platform on AWS. Both the Anthropic managed and the Google managed forms of Claude Models on Google Cloud are stable as well, along with Microsoft Foundry and the Claude API itself. The workflow in question, which sends a batch's `refusal` results to another model, is retrying refused batch requests.